**Telling apart the 403 errors of a Claude Tag credentials listing**

All four named errors of the Claude API's beta List Bundle Credentials endpoint for Claude Tag use HTTP status 403, so a client has to read the response body to learn which one occurred. Codes like `api_key_scope_missing` or `claude_tag_writes_not_enabled` are delivered there as a nested value. The client opens the `error` object, then its `details`, and reads the code at the path `error.details.error_code`.